**If I turn on Omit offline_access for our in-app Workforce Identity connection, won't that change how Claude Desktop signs in too?**

Not while the sign-in flow is `broker`, the operating system's Microsoft identity broker. **Omit offline_access**, on the **Connection** page, is how you keep Claude Code from storing a refresh token when it signs in with the browser instead of the Entra broker, and Claude Desktop's brokered sign-in is unaffected by it. If you filled in **Scopes**, leave `offline_access` out there too, and keep in mind that **Scopes** does apply to Claude Desktop. Without a stored refresh token, developers sign in again each time the token expires.